For anyone checking which kind of statement a data plugin will send to a warehouse or database, one Claude marketplace listing names a single type: SELECT, the SQL statement that retrieves data. According to that listing, no other kind of statement is sent. The plugin described is Analytics Agent, which works with Snowflake, Databricks, other queryable warehouses and databases, and CSV and SQLite files.